**Q: Our admin added PagerDuty to Claude Tag in the middle of an outage. We already have a long thread going with Claude. Do we have to abandon it and start over to get PagerDuty data?**

You can stay where you are. Threads started after the PagerDuty connector was added pick it up on their own, but a thread that already existed needs a nudge: ask Claude to use the service by name. For example:

```text
@Claude use PagerDuty to check who is on call
```

Either way, the channel must be one where the PagerDuty connector is on. In such a channel, Claude Tag can read incidents and on-call schedules for your incident work.